A portfolio manager at a hedge fund wants AI-assisted analysis run directly on the market data his firm already uses, without leaving his usual tools. FactSet said this wish is increasingly common among its clients, whom it lists as institutional investors, asset managers, hedge funds and banks wanting workflows against select sets of FactSet data.

FactSet's response is a partnership with Anthropic. In a statement on Anthropic's Claude for financial services page, FactSet said the partnership lets it bring Claude into a hosted programmatic environment where clients can reason over FactSet's foundational market data, research and analytics in the tools they already use. FactSet also reported an internal effect: firm-wide adoption of Claude Code across its engineering organization was accelerating how quickly it ships those capabilities.